An advisor sees that a client's brokerage account is titled to the client individually although the estate plan meant it for a trust. He wants to know whether that makes the plan legally defective and what to do about it. The estate-and-tax-brief skill in Anthropic's Claude for Financial Advisors plugin places that question out of scope: no legal advice and no legal conclusions.

The skill flags discrepancies for the advisor, and where appropriate the household's estate attorney, to evaluate. It tells Claude never to state that a mismatch is legally deficient and never to recommend a specific fix. What it offers in place of a fix is a sentence on every flagged mismatch recommending that the advisor involve the estate attorney before advising the client, naming the attorney when a source names one. The brief also carries a standing not-legal-advice note above its Executive Summary.